The `metrics` list in a hillclimb `_state.json` decides the report's headline when the eval for a Claude-powered app has multiple metrics. The first metric of kind `binary` becomes the headline, and `metrics[0]` is used if none is binary, so the list should be ordered with that in mind. Here `pass` is the headline:

```json
"metrics": [
  {"id": "pass",    "kind": "binary", "label": "Pass"},
  {"id": "quality", "kind": "judge"}
]
```